**Structured outputs: stable on every listed Claude platform**

Claude's structured outputs feature, which has Claude return JSON that follows a supplied JSON schema, carries stable status on each of these platforms:

- Claude API
- Amazon Bedrock
- Amazon Bedrock (bedrock-runtime)
- Claude Platform on AWS
- Claude Models on Google Cloud (Anthropic managed)
- Claude Models on Google Cloud (Google managed)
- Microsoft Foundry

No entry on this list is marked beta. Google Cloud appears twice because the Anthropic managed and Google managed offerings are listed separately, and each of them is stable.